**Summarizing a prior conversation from Python (Claude Agent SDK)**

A Python program that wants shorter history, plus confirmation that the summarizing happened, first talks to Claude and then continues the same conversation. The confirmation is a `SystemMessage` whose subtype is `compact_boundary`, carrying `pre_tokens` and `trigger`. The follow-up prompt that produces it is `/compact`.

```python
import asyncio
from claude_agent_sdk import query, ClaudeAgentOptions, ResultMessage, SystemMessage


async def main():
    try:
        async for message in query(
            prompt="Explain what this project does",
            options=ClaudeAgentOptions(max_turns=2),
        ):
            if isinstance(message, ResultMessage) and message.subtype == "success":
                print(message.result)
    except Exception as error:
        print(f"Session ended with an error: {error}")

    async for message in query(
        prompt="/compact",
        options=ClaudeAgentOptions(continue_conversation=True, max_turns=1),
    ):
        if isinstance(message, SystemMessage) and message.subtype == "compact_boundary":
            print(message.data["compact_metadata"]["pre_tokens"])
            print(message.data["compact_metadata"]["trigger"])


asyncio.run(main())
```